`MessageDisplay` is a Claude Code hook event that runs while an assistant message streams to the screen. Claude Code shows such a message in increments. Whenever a batch of newly completed lines is ready to render, the hook is called once with those lines, and the text it returns is drawn where they would have been. The number of calls follows the message: a long one causes several, while a short one may cause just one.